# Listing an Organization's Roles with the Claude Compliance API

The Claude Compliance API includes an endpoint called List Compliance Roles, which answers one question: which roles exist in a given organization? It is a GET request:

```
GET /v1/compliance/organizations/{org_uuid}/roles
```

The organization is chosen in the path. The single path parameter, `org_uuid`, is a string holding the UUID of the organization whose roles you want.

## The shape of the answer

A successful response is a JSON object with three top-level fields. The roles themselves arrive in `data`, an array of objects. Beside it sit `has_more`, a boolean, and `next_page`, which is either a string or null. Those last two fields concern pagination, meaning the delivery of a long list across several requests.

Every object in `data` describes one role through five fields:

| Field | Type | Meaning |
|---|---|---|
| `id` | string | Role identifier |
| `name` | string | Role name |
| `description` | string | Role description |
| `created_at` | string or null | When the role was created |
| `updated_at` | string or null | When the role was last updated |

The `name` and `description` fields are the ones a person reads. In Anthropic's sample 200 response for this endpoint, the role's `name` is "Organization Admin" and its `description` is "Full administrative access to organization settings and members". The first labels the role, and the second states in a sentence what the role covers.